Checking whether an EU VAT number such as DE811569869 is valid, finding today's 10-year Bund yield, or seeing whether civil-protection warnings are active in Germany right now are among the requests suggested for Claude by one marketplace plugin. Two more suggestions use the business's own accounts: listing open weclapp quotations older than two weeks, and finding which Etsy listings sold last week. All five examples come from the Claude marketplace listing for AnythingMCP, which connects Claude to business APIs.